# Choosing how to customize the bottom of Claude Code

Start from what you want to see, then pick the lightest tool that shows it.

**You want clickable links when an ID shows up in the conversation.** This needs no script. Configure the `footerLinksRegexes` setting, which adds clickable link badges to the footer, instead of building a status line.

**You want a persistent readout.** Use a status line, the bar at the bottom of Claude Code that displays the output of a shell command. It suits monitoring context window usage, tracking session costs, distinguishing one session from another when you work across several, and keeping git branch and status visible. There are three ways to get one.

- *Let Claude Code write it.* Run `/statusline` followed by a description in ordinary language, such as `/statusline show model name and context percentage with a progress bar`. The generated script goes into `~/.claude/`, your settings are updated for you, and you may be asked to approve file edits along the way.
- *Use a one-liner.* Because the `command` field runs in a shell, it can contain the command itself and no script file is needed. The example below parses the session JSON with `jq` and prints the model name and context percentage.
- *Write a script file.* Point `command` at the file's path. Bash scripts work on macOS and Linux; on Windows, use PowerShell or Git Bash.

```json
{
  "statusLine": {
    "type": "command",
    "command": "jq -r '\"[\\(.model.display_name)] \\(.context_window.used_percentage // 0)% context\"'"
  }
}
```